# Symptom table: surprises on a developer's machine after 2.1.352

Claude Code 2.1.352 shipped on December 17, 2026. If something behaves differently after the update, match it against this table.

| What you notice | What the release changed | What you can do |
|---|---|---|
| Fullscreen scrolling no longer accelerates. | Scroll acceleration became off by default in Terminal.app, Ghostty and Rex. | Set `wheelScrollAccelerationEnabled` to `true`. |
| A startup warning mentions `CLAUDE_CONFIG_DIR`. | A warning was added for values beginning with `~`, which isn't expanded and so gives each project a separate config folder. | Use a path that doesn't begin with `~`. |
| Auto mode blocks a recursive delete although an ask rule covers it. | Where you can allow a blocked command, deletes flagged by the safety check became blocked first. | Allow a retry; the ask rule's prompt opens after that. |
| `/mcp` lists project servers as pending approval or rejected. | It began listing such servers from `.mcp.json`. | Follow the advice shown for each server. |
| Grep and Glob run faster on Windows. | They started reusing one search process, also on Bedrock, Vertex and Foundry. | To opt out, put `rg` on `PATH` and set `USE_BUILTIN_RIPGREP=0`. |

The first row is limited to the three terminals named, and the last row is limited to Windows.